**Q: My Claude Code usage seems high. Can I see which parts of my setup it's going to?**

Run the `/usage` command in Claude Code:

```
/usage
```

It splits your recent usage into three categories: skills, subagents, and MCPs. That breakdown lets you see how much each of those pieces accounts for. The June 30, 2026 article "Loop engineering: Getting started with loops" lists `/usage` under reviewing usage, one of the habits it recommends for keeping the token consumption of agent loops within clear boundaries.